Before a budget meeting, an IT lead at a nonprofit, Hannah, needs to check whether her organization's plan covers letting Claude reply in Slack channels shared with outside partners, and whose job the setup would be.

Anthropic's Claude changelog entry for Claude Tag support in Slack Connect channels answers both points. Slack Connect channels are those shared with another organization. The entry, dated October 14, 2026 and labeled beta, lists two account types: Team and Enterprise. Its surface is Slack, and its department is IT and admins. That fits how the feature is controlled, since an Owner or a Claude Tag admin is the one who lets Claude answer in these channels, and it is off by default. Hannah should confirm that her nonprofit has a Team or Enterprise account.